**Which ID links my result to the agent's custom tool call in Managed Agents?**

*PHP dev here, though a Python sample is fine. Do I match on the tool name?*

Match on the event's ID. In Claude Managed Agents (beta), the `agent.custom_tool_use` event carries the tool's name, its input, and the `evaluated_permission` outcome. If the call is allowed, run the tool in your own system and send `user.custom_tool_result` with that event's ID and the result content. The parameter is `custom_tool_use_id`, spelled `customToolUseID` in PHP, `customToolUseId` in Java, and `CustomToolUseID` in C# and Go. In Python, with `call_tool` standing for your own function:

```python
client.beta.sessions.events.send(
    session.id,
    events=[
        {
            "type": "user.custom_tool_result",
            "custom_tool_use_id": event.id,
            "content": [{"type": "text", "text": call_tool(event.name, event.input)}],
        },
    ],
)
```